What separated the "team" from the single agent in Anthropic's elapsed-time tests was mostly its instructions and tools, because delegation almost never happened. On research-level physics, all 280 attempts went by without a helper. On DRACO only 5 attempts in 300 started one, and on Humanity's Last Exam 13 in 1,479. Those counts, taken without the time sentence and clock, describe a Claude Opus 5.5 lead agent that had an uncapped tool for launching helpers of the same model.